`failed_check_accepted_risk` is the status that turns the resolution of a row 9 placeholder into a review item. In the Compliance API's daily Security posture check, you store that placeholder when your newest activity for a control carries `accepted_risk` but the response has `attestation` `null` and a `status` of `passed`, `matches_profile`, or `exceeds_baseline`. If it later resolves because the attestation shows as `failed_check_accepted_risk`, flag it for review a single time, since the risk is in effect.